**`state` of a Security posture attestation**

`state` is the field of the `attestation` object that says whether an attestation shown by the Claude Compliance API Security posture endpoint is in effect. `in_force` means it is. So does `null`, which has the same meaning and appears only on manual controls. The values `review_due`, `setting_changed` and `check_passing` each mean the attestation is not in effect. For any `state` outside this list, read the attestation as not in effect. A `null` `state` inside the object differs from a `null` `attestation`, where no object is shown at all.